URL validation in Claude Platform's web fetch tool ties each fetch to an address that already appeared in the conversation. Three origins count: user messages, results from client-side tools (tools your application runs), and earlier web search or web fetch results. An address found only in Claude's own output cannot be fetched. The rule exists to minimize data exfiltration, and residual risk remains with it in place.